# Decision guide: fix or appeal a plugin decision in Anthropic's directory

Anthropic's directory, managed through the developer portal at claude.ai/directory/manage, can turn down a plugin in two ways. A *refusal* stops a single version. A *rejection* stops the entire submission until you resubmit it. Both can be appealed, but fixing the plugin can end an appeal, so choose before you touch the code.

| | Refusal | Rejection |
|---|---|---|
| What it stops | One version | The submission, until it is resubmitted |
| Can it be appealed? | Yes | Yes |
| What ends the appeal option | A new commit replaces the version, and the appeal no longer applies | Editing or resubmitting the plugin |

**You believe a refusal was wrong.** Appeal, and keep new commits off the tracked branch while you wait. If Anthropic agrees with you, the refused version is published.

**You believe a rejection was wrong.** Send the appeal first. Once the plugin has been edited or resubmitted, the rejection can't be appealed.

**You accept a rejection.** Resubmit, because the directory no longer scans a rejected submission. Look under **Requested changes** on the **Review** tab for anything the reviewer asked for, change the plugin, push, and select **Resubmit for review** on that tab. All checks then run again.

**Limits on appealing.** The person who appeals must be a member who can edit the plugin, and each decision can be appealed one time, so put your full argument in the statement. Some decisions have a deadline, and the plugin's page shows it when there is one. When the page offers no appeal, contact Anthropic instead.